A `TypeError` shows up in the logs of a school timetable helper. The offending Python line reads `m.capabilities["image_input"]`, written by a developer who expected the nested part of a model's details to be a plain dictionary.

It is no dictionary. In the Python SDK, every field of a model object from the Claude Models API is a typed attribute, and that includes `capabilities`. Fields are read with dot notation, and bracket access raises `TypeError`. The repaired code uses dots all the way down:

```python
m = client.models.retrieve("claude-opus-4-8")
m.display_name

if caps := m.capabilities:
    caps.image_input.supported
```

The same rule covers `id`, `display_name`, `max_input_tokens` and `max_tokens`. Since `capabilities` can also be `None`, the fix adds a guard before reaching into it, and the check finishes at `.supported`, the leaf value that tells whether the model has the feature.